Packing and concurrent execution both target the finish time of a job on the Claude API. Concurrent execution runs independent tasks at the same time. Packing puts several items into a single request, which is possible only where the task allows it. With these levers applied, rate limits set the bound on how long the job takes. Packing alters what the model reads, so per-item quality has to be confirmed on an eval, the test set used to judge output quality.